A bakery chain's developer is writing tooltips for an internal catalog of the company's Claude workspaces. Her draft defines a project as "a folder of conversations," but a store manager objects that his project is one long conversation where Claude keeps spinning off pieces of work.

Both descriptions are right, because Claude has two kinds of project. A classic project bundles chats. A project in the new projects experience is a single ongoing conversation in which Claude coordinates related work and opens a thread for each task; it holds remote sessions instead of chats.

The Compliance API, available for this data only to Claude Enterprise organizations, returns both kinds from its project endpoints. Her catalog can choose the right tooltip by reading `is_coordinated` on each project: `false` means classic, and `true` means the new projects experience.